**Does the Microsoft 365 connector look for sensitivity labels on every kind of file?**

No. For the sensitivity label blocking beta that Anthropic announced for Claude Enterprise plans on November 18, 2026, Claude's Microsoft 365 connector checks only five file types: Word, Excel, PowerPoint, PDF, and MP4. The feature lets an organization choose Microsoft Purview sensitivity labels so that Claude won't read content carrying them, on a best-effort basis, but files in formats outside those five are not checked by the connector.